Having read separate examples of Claude Code hooks, `CLAUDE.md` files and `settings.json` files, a graduate student named Olu still cannot picture how one person uses all three together. He wants to see a whole setup from start to finish instead of loose parts.

In the GitHub repository anthropics/claude-code-playground, the folder for that is `claude-code/workflows/`. It holds end-to-end personal Claude Code setups that combine hooks, `CLAUDE.md` files and `settings.json` settings. The sibling folders `hooks/`, `claude-md/` and `settings/` each cover one of those pieces, while `workflows/` shows them assembled.

The word "personal" matters here. The setups come from people on Anthropic's DevRel team and are shared as-is, not as recommendations. The repository's main README asks readers to treat its content as "here is what we did", not "here is what you should do".